The release meeting for a bug-triage bot is on Friday, and its developer has a spreadsheet of Claude API configurations: different models and `effort` settings, each with an eval pass rate and a bill. Sorting by price picks one winner, and sorting by accuracy picks another.

The production cutover decision comes from a plot. Each configuration becomes one point, with eval score on one axis and cost per completed task on the other. The developer then takes the Pareto frontier, meaning the points that no other configuration beats on both score and cost, and chooses among those. Cost is counted per task because a cheaper model that fails still bills its tokens and then the retry.

For a cutover, the points should rest on around fifty cases and at least five trials per configuration. The winner is shadow-run on live traffic before the switch.